Tax season starts next week, and a bookkeeping app's Ruby code still reads the preview-era fields for Claude's uploaded instruction folders. Nobody has time to rewrite it now, but a routine dependency refresh is scheduled.

The team should hold the SDK back. Releases earlier than those that dropped the `skills-2025-10-02` header are typed to the beta response shapes of the Claude Skills API, which manages Agent Skills. For Ruby that means releases before 1.67.0; for Python, before 1.2.0; for TypeScript, before 0.122.0. Code that depends on those types, reading `display_title` or `latest_version` for example, should stay on an earlier release until it is migrated.

Waiting is supported: migration is optional, and requests that send the header keep working and keep returning beta shapes. The upgrade can ship together with the field renames.